# Decision Guide: Timing and Controlling a Claude Managed Agents Deployment

A scheduled deployment in Claude Managed Agents starts sessions on a cron schedule. These questions cover when it fires and how to stop it.

**Does the job need to start at an exact second?** A deployment does not promise that. Expressions are 5-field POSIX cron (`min hour dom month dow`) and resolve only to the minute. Firing is also jittered to spread load, by as much as 15% of the gap between runs, with a 5-second minimum and a 9-minute maximum. For a run every 10 minutes, 15% is 90 seconds. For a daily run, the 9-minute ceiling applies.

**Local time or UTC?** The `timezone` field takes an IANA id, and daylight saving is handled by wall clock. Spring-forward times that never occur are skipped, while fall-back times fire twice. If either outcome would cause trouble, schedule outside 1–3 AM or use UTC. Check `schedule.upcoming_runs_at` in the response to see the next fire times.

**Want to try it before relying on the schedule?** Trigger a manual run, which fires immediately:

```
POST /v1/deployments/:id/run
```

**Stopping for a while?** Pause the deployment. Future triggers are suppressed and `paused_reason` is set. Sessions already running carry on, and manual runs remain allowed. After unpausing, the deployment picks up at the next occurrence and does not backfill what it missed.

**Stopping for good?** Archive it. Archiving is terminal, so choose pause if the deployment might be needed again.